Jonas designs lab reports for a university chemistry department. He wants an agent to use the department's blank report layout, a diagram of the apparatus and a table of reagent codes. None of these is code to run or prose to study, so he is unsure where to put them. The Agent Skills format recommends an optional `assets/` directory, beside the skill's `SKILL.md`, for static resources, and it names three kinds. Templates cover document templates and configuration templates, which is where the report layout belongs. Images cover diagrams and examples, which suits the apparatus drawing. Data files cover lookup tables and schemas, which describes the reagent codes. All three of Jonas's files can therefore go into `assets/`.